Permission to use a connected tool during a video call comes from the individual whose tool it is. Claude requests it on first use, and an approval then carries forward. Spoken requests are handled differently for now, since Claude checks every time so it can confirm the speaker's identity. Anthropic described this approval process for Claude Meetings in its beta announcement of November 12, 2026.